Running Claude Opus 5.6 at standard speed is a matter of deleting fast mode settings. This Messages API body for Claude Opus 5.5 asks for fast mode:

```json
{
  "model": "claude-opus-5-5",
  "max_tokens": 4096,
  "speed": "fast",
  "messages": [{ "role": "user", "content": "..." }]
}
```

Change the model to `claude-opus-5-6`, delete the `"speed": "fast"` line, and stop sending any `fast-mode-2026-02-01` beta header. With Claude Managed Agents, the edit happens inside the agent's `model` object (C# and Go: `Model`). In both products the field that goes away is `speed`, which C# and Go spell `Speed`.